"Can I see by hand what has happened since my last pull?" asks a developer at a bike-share operator, who has one saved Activity Feed response open in a terminal. The Activity Feed is the Compliance API's list of organization events on Claude Platform, and a single cURL call fetches the page of activities just newer than that saved response:

```bash
curl --fail-with-body -sS -G \
  "https://api.anthropic.com/v1/compliance/activities" \
  -H "x-api-key: $ANTHROPIC_COMPLIANCE_ACCESS_KEY" \
  -H "anthropic-version: 2026-10-21" \
  --data-urlencode "limit=5000" \
  --data-urlencode "before_id=activity_01DeFgHjKmNpQrStUvWxYzAb"
```

The `before_id` value is the `first_id` copied from the previous response, so the developer swaps in their own. It is an opaque string and must not be parsed. The key goes in `x-api-key` and needs the `read:compliance_activities` scope. A `limit` of 5000 is the largest page allowed. If the reply shows `has_more` as `true`, newer pages remain to be fetched.